**The `claude_code.` prefix on Claude Agent SDK audit events**

`claude_code.` is the prefix on the names of audit events that the Claude Agent SDK exports. Events referred to in short form as `tool_decision`, `tool_result`, `mcp_server_connection`, and `permission_mode_changed` leave the Claude Code CLI as OpenTelemetry log records with that prefix in front. The tool decision event, for example, is named `claude_code.tool_decision`. Because they are log records, they belong to the log events signal, which is enabled with `OTEL_LOGS_EXPORTER`.